Someone who can sign in to two Anthropic organizations has to pick the correct one before connecting an Amazon S3 bucket in the Claude Console. The correct one is the organization whose workspaces will use that bucket for customer-owned storage under Enterprise Frontier Safeguards, which is in beta. The reason lies in the bucket's IAM roles, through which Anthropic gets its access: they accept only that organization's ID.